**Q: I'm new to Claude Tag. My script tried to add a credential to one of our Bundles and got `bundle_attachment_not_supported`. I wasn't uploading any attachment, so what is it complaining about?**

The error is about the Bundle, not about your request body. A Bundle credential is a secret that Claude Tag adds to requests sent by sessions using that Bundle, and you create one with `POST /v1/organizations/claude_tag/bundles/{bundle_id}/credentials` in the beta Claude Tag API. That endpoint answers with HTTP 400 and `bundle_attachment_not_supported` in `error.details.error_code` when the Bundle already has an attachment that the API does not support editing. Such a Bundle can be changed only in claude.ai, so make the change there instead of through the API.